Turning earlier research, modeling, valuation and chart work into one finished equity research report, delivered as a DOCX file, is the job of the last step in Anthropic's initiating-coverage skill. That step is Task 5, Report Assembly. The skill belongs to the equity-research vertical plugin in the anthropics/financial-services repository on GitHub, and the workflow document says Task 5 cannot be completed without all previous work products.